**Should I untick the plugin box when connecting HubSpot to Claude Tag?**

*By habit I uncheck optional extras. The HubSpot connect form has a box about including a HubSpot plugin. A colleague says she never saw that box. Which of us has to do something?*

Leave the box selected. The HubSpot plugin, from Anthropic's plugin marketplace, is how Claude knows how to call HubSpot's API, and the Claude Tag HubSpot connector is meant to be paired with it. If the connect form doesn't offer the plugin, as in your colleague's case, the admin adds it separately on the **Skills and plugins** tab of the Claude Tag admin settings (https://claude.ai/admin-settings/claude-tag?access=plugins).